The **Delivery** column in the Claude Console reports the state of each OpenTelemetry destination, an OTLP endpoint that receives Claude API spans. Two of its states reveal more detail on hover. Pointing at **Failing** displays the last delivery error, and pointing at **Disabled** displays the reason that the destination isn't receiving spans.